The header value `managed-agents-2026-04-01` is the only beta header that outcomes need in Claude Managed Agents. Outcomes are goals that the agent iterates toward while a grader scores its work against a rubric. The SDK applies this header by itself to all `client.beta.sessions.*` calls, which includes `client.beta.sessions.events.send` in Python, so no outcome-specific header has to be added.